Anthropic's API and the Workbench are the tools that Anthropic's coding solutions page (claude.com/solutions/coding) names for developers integrating Claude into their apps. The API lets developers customize how Claude fits into their solution, while the Workbench is where they improve and evaluate prompts. Anthropic adds that its rich docs and tooling can "turn anyone into an AI developer." The stated aim of the integration is to deliver production-grade solutions faster.